A newsroom engineer maintains a shell script listing each agent and environment file behind the fact-checking assistant, so that edits get pushed after changes. The list keeps falling out of date.

The script isn't needed. `ant apply`, the CLI command (version 1.30.0 or later) that keeps Claude API resources in sync with files, already holds that list in `claude-lock.json`, the lockfile recording which resource each file created. The engineer can simply run it bare:

```bash
ant apply
```

Given no arguments, the command reconciles all files that the lockfile tracks.

New files are covered too when it runs at a terminal. It looks under the lockfile's directory for resource files that aren't tracked yet, lists them, and offers to add them. That offer depends on a terminal: in CI, a bare `ant apply --yes` skips a newly added file, whereas `ant apply --yes .` includes it.